Scenario Planning, Phase 7 of the Parameter Fixation Strategy reference in Anthropic's bio-research plugin, deals with what happens if a fixed parameter becomes untenable. A fixed parameter is a project choice the scientist has decided must stay. For each one, the scientist fills in four items: why it is fixed, the risk if it fails (what breaks), a contingency (what could float instead), and the alternative project that would result from fixing something else.